A developer building a recipe-suggestion app has collected a folder of shell scripts, each one a hand-written `curl` request against a different part of the Claude API. Whenever she needs to touch a resource that she has no script for, she writes another one and copies the boilerplate across.

The Anthropic CLI covers this job. It is a command-line tool invoked as `ant`, and it exposes every Claude API resource as a subcommand. Because the coverage is complete, she can stop writing one raw HTTP script per resource and call the matching `ant` subcommand from her terminal or her scripts.

The CLI quickstart on platform.claude.com explains installation, authentication, the command structure and how to send a first request. The subcommand syntax for each resource follows that command structure.